A document production specialist at a brokerage keeps finding a gap of white space between section titles and the thin lines beneath them in Word reports. She wants to know how the S&P Global plugin's tear-sheet skill (anthropics/financial-services on GitHub) avoids it.

Its `createSectionHeader(text)` function returns a single paragraph. The title is bold, size 22 (11pt), in the PRIMARY navy color 1F3864. The line is not a separate element; it is a bottom border on that same paragraph:

```javascript
spacing: { before: 240, after: 0 }, // 12pt before, 0pt after
border: {
  bottom: { style: BorderStyle.SINGLE, size: 1, color: COLORS.TABLE_BORDER },
},
```

`COLORS.TABLE_BORDER` is CCCCCC. The skill explains the reason: a separate rule paragraph adds its own before and after spacing, which causes excessive whitespace below section titles. With 0 spacing after, the rule sits tight against the header text.